**Q: How does the Sentry triage agent decide which issues matter most?**

A run of the agent in the Sentry triage quickstart for Claude Managed Agents (`managed-agents/sentry` in anthropics/claude-quickstarts) narrows things down in three steps. It begins by searching the selected Sentry project for unresolved issues seen in the last 24 hours. For the highest-impact candidates, it pulls representative events, stack traces, and release and trace context. It then classifies each issue as one of four kinds: new, regression, escalating or ongoing. The ranking is by users affected. Seer analysis of the top issues and the written report follow these steps.